A coffee wholesaler's reporting bot asks Claude for sales by region. Revenue appears as "258k" in one report and with full decimals in another, and the developer is unsure how to say that the number of regions varies.

An XML template in the Claude API prompt can express both points. Placeholder values such as `$0.00`, `0`, `0.0%` and `Product Name` show the format of each field. A `...` after an element shows that the element repeats.

```text
Structure the report like this:

<regional_performance>
    <region>
        <name>Region Name</name>
        <revenue>$0.00</revenue>
        <growth>0.0%</growth>
    </region>
    ...
</regional_performance>
```

Here `$0.00` indicates dollars with two decimals, and `0.0%` indicates a percentage with one. A filled-in entry would carry values like `$258,960.00` and `12.8%`. The `...` asks for further `<region>` entries. The same device works for a list of `<product>` elements, where `0` marks a whole-number unit count.